**Q: When all three groups do the same part of a lesson in different ways, how is Anthropic's `k12-lesson-differentiation` skill supposed to lay that out? And where do teacher tips go?**

The skill calls this parallel tier content: the Below, At and Above tiers doing one phase differently. Its output contract requires the three versions to sit side by side so they can be compared, at about 25 words or fewer each. Three back-to-back multi-sentence paragraphs are never allowed for this.

Tips follow a separate rule. Any aside longer than one sentence must be set apart as its own note instead of being buried in a paragraph. The contract's examples are misconception watch-fors, confer prompts and deployment guidance.